Architecture students upload portfolios to a critique app, and the files are heavy with renderings. The developer embeds each portfolio in the request together with a long rubric and sample work, and some requests turn out too big even though the portfolio alone looked small enough.

The ceiling on the first-party Claude API is 128 MB per request, and it measures the full payload. The rubric, the samples and any other content sent with the PDF all count. Other platforms may set a different figure, so 128 MB shouldn't be hard-coded as universal.

To keep the payload light, upload the portfolio through the Files API and reference the resulting `file_id` in the `document` block, where the platform supports that. In Python:

```python
client = anthropic.Anthropic()
with open("portfolio.pdf", "rb") as f:
    file_upload = client.files.upload(file=("portfolio.pdf", f, "application/pdf"))
```